Whatever a Claude Managed Agents (beta) session emits between your message and your connection is absent from its server-sent event stream, which has no replay of earlier events. A C# client closes that gap by being connected when the message goes out. Calling plain `StreamStreaming` early does not achieve this, as it connects only once reading starts. The call that does is `StreamStreaming` through `WithRawResponse`:

```csharp
var events = client.Beta.Sessions.Events;
using var stream = await events.WithRawResponse.StreamStreaming(session.ID);
await events.Send(session.ID, new()
{
    Events =
    [
        new BetaManagedAgentsUserMessageEventParams
        {
            Content = [new BetaManagedAgentsTextBlock { Text = "List the files in the project" }],
        },
    ],
});
```